An assistant on Claude Sonnet 5.5 has reasoned through several turns of a message thread (beta) on the Claude Messages API, and the application now swaps in a new tool list. That calls for a new create request with the full conversation, and on this model, as on Claude Opus 5.6, the old reasoning blocks are no longer valid and may trigger a 400. Sending the history stripped of all `thinking` and `redacted_thinking` blocks avoids the error, and Claude Sonnet 5.5 then replies without its prior reasoning.